**Q:** Suppose a Claude API response value can be either an object or a bare primitive like a string. Object variants get flattened into one struct in the Go SDK, but a bare string has no property name. Where does it go?

**A:** It gets its own field on the same flattened struct. When a response union in the Anthropic Go SDK includes primitive values, the primitive fields sit next to the object properties. Two things mark them: the field name starts with `Of`, and the struct tag has the form `json:"...,inline"`. The properties that come from object variants keep their ordinary names and tags, such as `DogBreed` with `json:"dog_breed"`. Request unions differ, since there every variant is a field prefixed with `Of` and only one may be non-zero.